`ClientCapabilities` and `ServerCapabilities` are the Model Context Protocol (MCP) fields where support for extensions is advertised under SEP-2133, the extensions proposal created 2025-01-21. A client lists its supported extensions in `ClientCapabilities`, and a server lists its own in `ServerCapabilities`. The proposal also named the Server Card as another place to advertise support, though the Server Card was still in progress when SEP-2133 was written. An extension here means an optional addition to the core specification.